Lin is learning front-end code and wants to add one more adjustable setting to a generative artwork without breaking the look of the existing ones.

The algorithmic-art skill in the anthropics/skills repository gives a pattern for each parameter control in the sidebar's Parameters section:

```html
<div class="control-group">
    <label>Parameter Name</label>
    <input type="range" id="param" min="..." max="..." step="..." value="..." oninput="updateParam('param', this.value)">
    <span class="value-display" id="param-value">...</span>
</div>
```

The outer `control-group` div wraps three pieces. The `<label>` names the setting. The range input is the slider, with `id`, `min`, `max`, `step` and `value` attributes, and its `oninput` handler passes the new value to `updateParam`. The `value-display` span shows the value. The skill says to add as many control-group divs as there are parameters, so Lin's new setting gets one more block in this shape.